**We're watching spend on our port, and I suspect reviewing every build fix in the Claude Code Migration Kit roughly doubles the bill for that step. Is that true, and why keep it?**

The suspicion is correct: the kit's survey build prompt (`prompts/05-survey-build.md`) itself says the review doubles each module slice's cost. It still requires adversarial review on every fix, under the same contract as Step 3. That contract calls for separate contexts, and every finding must cite a rule or a source line. The justification comes from an earlier migration run. According to the prompt, Run 1 skipped the per-file review pass entirely, and the exact failure class that the review catches survived to the compiler. The prompt points to RUN-NOTES, under Run 1 deviations, for the record.